Running in the cloud does not by itself put a session on `/v1/compliance/apps/sessions/remote`. For Claude Enterprise organizations, those Compliance API remote session endpoints draw on four sources: the new projects experience, Claude Duet, Claude Tag and Cowork. Coding work hosted on cloud infrastructure falls outside that list unless it is part of a project in the new projects experience (beta coverage). The excluded category is Claude Code cloud sessions, together with Claude Code cloud scheduled tasks.